**A local file could be sent in place of a key ARN**

Suppose a customer replies with `@.env` where an ARN, resource name or vault URI was expected. Passed along unchecked on the command line, that string causes the contents of the named file to be transmitted. To prevent it, the platform refuses any character other than a letter, a digit, `:`, `/`, `.`, `-` or `_` before registering the customer's Enterprise Frontier Safeguards (EFS) key with the Claude Platform Admin API. The tool that treats such values as file names is the `ant` CLI.